**Q: I'm the Primary Owner of our Claude organization. I saved an internal help contact, but my own Settings > Account page doesn't show it. Is something broken?**

That's expected behavior. The Primary Owner doesn't see the internal help contact on their own account page. To check how it looks, ask another member to open Settings > Account and find "Your organization's help contact," which shows the email address and the name, if you added one.

Have them check somewhere other than the Claude mobile apps, where the contact doesn't appear. If they belong to several organizations, yours should be the one they're currently using. The internal help contact, available on Team and Enterprise plans, is whom members ask about access, seats, and features the organization manages.